An external key in the Claude API is a CMEK (customer-managed encryption key) config that belongs to the caller's organization. The beta organization endpoints represent it as a `BetaExternalKey` object, which the Update External Key endpoint returns. Its scope is the organization rather than an individual workspace. Workspaces use a config by attaching to it, and once any workspace references the config, its provider fields become effectively immutable.